**Q: What admin features came with the August 2025 update to Claude's business plans?**

Anthropic listed four admin controls for Claude business plans on August 20, 2025. Self-serve seat management covers buying seats, allocating them and provisioning users through the admin panel. Granular spend controls set spending limits for the organization and for individual users. Usage analytics show Claude Code metrics in Claude, such as lines of code accepted. Managed policy settings deploy and enforce settings, such as tool permissions, across all Claude Code users. Anthropic said it built these controls to give organizations the visibility and management capabilities they need for employees to work productively with Claude.